The amendment-history skill belongs to the commercial-legal plugin, also called the Commercial Counsel plugin, in Anthropic's claude-for-legal GitHub repository. It loads a base agreement together with all of its amendments and reads them in chronological order. From there it does one of two jobs: it summarizes what changed across the whole contract over time, or it follows a single provision through every version to find its current controlling language, meaning the wording that governs now.